**Q: My tools return huge JSON blobs and I only want a sum out of them. I assumed Claude only pays tokens for the fields it uses. Why is my usage so high?**

That assumption is mistaken. With traditional tool calling in the Claude API, every tool result passes through Claude's context window, including fields that contribute nothing to the answer.

The Claude Cookbook tutorial on Programmatic Tool Calling (November 24, 2025) showed this with `claude-sonnet-4-6` and a mock expense API. Just to sum totals and compare them against budgets, the model had to ingest potentially 100+ expense records per employee, each carrying metadata such as receipt URLs, approval chains and merchant information. Programmatic Tool Calling (PTC) addresses this by letting Claude write code that processes such data in the code execution environment instead.